# Six Student Commands in the Legal-Clinic Plugin, Compared

The legal-clinic plugin ("Claude for Law School Clinics") in Anthropic's anthropics/claude-for-legal repository gives law clinic students six working commands. Its onboarding skill, `ramp`, presents them by occasion and by output.

| Command | Occasion | Output |
|---|---|---|
| `/client-intake` | A client interview | A formatted case summary with issues spotted, conflict flags and triage |
| `/draft [doc type]` | A first draft of a common document is needed | A practice-area template filled from case notes |
| `/memo` | A case needs internal analysis | An IRAC-format memo with research gaps flagged |
| `/research-start [issue]` | Legal research is beginning | A roadmap of statutes to check, case law areas and search terms |
| `/status [audience]` | Someone needs an update on a case | A summary tailored to the client, the professor or the court |
| `/client-letter [type]` | Routine correspondence | An appointment confirmation, document request or status update built from templates |

Two commands carry an explicit caveat in the skill's own table. What `/draft` returns is a "starting point, not final", and what `/research-start` returns is "leads, not authoritative cites".

The arguments differ as well. `/client-intake` and `/memo` are listed without one, while the other four take a document type, an issue, an audience or a letter type. `/status` and `/client-letter` can both update someone on a case, but the first shapes a summary for a chosen audience and the second fills a correspondence template.

During onboarding, the `ramp` skill has Claude cover three points for every one of the six commands: its function, the things it explicitly does not do, and what the student must check before depending on the result.